**Setup's done and I'm new to administering Claude Tag. Where do I change things now, and how is it laid out?**

After launch, you manage Claude Tag (Claude in your team's Slack channels, on Team and Enterprise plans) at `claude.ai/admin-settings/claude-tag`. The top of that page carries organization-wide settings such as **Enable Claude Tag in Slack**, **Direct messages**, and **Model**.

Below those is **Claude's access**, the area that holds what Claude can reach. It has five tabs:

- **Bundles**
- **Claude's connectors**
- **Personal connectors**
- **Skills and plugins**
- **Channels**

The spend limit is one setting that lives elsewhere: you change it at `claude.ai/admin-settings/usage/claude-tag`.